**Q: Scripting an EFS bucket migration through the Admin API. Which calls, in what sequence? And do transcripts need a separate update?**

**A:** For Enterprise Frontier Safeguards (EFS, in beta), register the new customer-owned bucket, activate it, and then send the attach request for each workspace with the new bucket's ID. Transcripts can go in that same request: if the workspace's `transcripts_storage` field (under `inference_data_privacy`) names the old bucket, set it to the new bucket's ID there. Attach the new bucket without detaching the old one first, since removing the old bucket first can send new Sealed Safety Data to Anthropic-managed storage. An attach doesn't take effect right away, so keep the old bucket and Anthropic's access to it. On Claude Platform on AWS, ask your Anthropic account team before changing buckets.